`restriction`, `unspecified`, and `null` are the stand-ins to use when the Claude API describes an open enforcement action on an end customer's user profile with a value you've never seen. An unknown kind of action, in the `type` field, counts as `restriction`. An unknown cause, in `reason`, counts as `unspecified`. An unknown `action`, the field for what the end customer can do to clear it, counts as `null`. All three fields belong to the entries of `enforcement_actions`.